Caching and batching are done, and a bug-fixing agent at a mobile-game studio still exceeds its budget. The lead accepts slightly fewer solved tickets for a lower bill and asks which settings make that exchange while the design stays on one model.

Five levers on Claude Platform set where a single model sits between cost and intelligence:

- model choice
- effort
- re-running failures at a higher setting
- budgets and caps
- an elapsed-time clock

These are tradeoffs, unlike free wins such as prompt caching. Effort shows the size of the exchange. On Anthropic's SWE-bench Pro subset, whose scores are not comparable to the public leaderboard, Claude Opus 5.5 solved 92.8% of tasks at `medium` effort for $0.22 USD per solved task, and 87.4% at `low` for $0.12 USD. The studio tests a newer model version first if one exists, and otherwise begins with effort.